Mei manages deployments for an online bookshop. Her Claude Code slash command takes three inputs, and teammates keep swapping the version and the environment because her hint names them only `arg1`, `arg2` and `arg3`.

The plugin-dev plugin's frontmatter reference offers advice for `argument-hint`, the field that documents expected arguments. Put each argument in square brackets, use descriptive names and not `arg1` or `arg2`, indicate optional versus required arguments in the description, and keep the hint concise but clear. It should also match the order of the positional arguments, the `$1`, `$2` and `$3` placeholders in the prompt. The reference's own example fits Mei's case:

```yaml
---
description: Deploy to environment
argument-hint: [app-name] [environment] [version]
---

Deploy $1 to $2 using version $3...
```

Here the app name lines up with `$1`, the environment with `$2` and the version with `$3`.